**Is sending a request and looking at the bill afterward the only way to learn how many tokens my messages use with Claude?**

No. The Claude API has a Token counting API, which calculates the token count for messages before you send them to Claude. You can measure a long conversation first and then decide whether to send it, shorten it, or split it. Anthropic added token counting on November 1, 2024, describing it as a way to determine the total number of tokens in a Message prior to sending it. On December 17, 2024, the Token counting API became available in the Claude API without a beta header.